The email address, user ID, IP address, and user agent of the person who started a chat all sit in one nested object in Anthropic's Compliance API: `actor`, with `type` set to `user_actor` and fields `email_address`, `user_id`, `ip_address`, and `user_agent`. Around it, a sample `claude_chat_created` record holds `id` (beginning `activity_`), `created_at`, `organization_id`, `organization_uuid`, `claude_chat_id`, and `claude_project_id`. Records like this fill the `data` array of the Activity Feed response from `GET /v1/compliance/activities`, which also returns `first_id`, `last_id`, and `has_more` for paging.